# Choosing credentials for the Usage and Cost Analytics API

The Usage and Cost Analytics API (beta) reports token counts at `GET /v1/organizations/analytics/usage` and USD cost at `GET /v1/organizations/analytics/cost`. Both endpoints work in each of the three setups below, but the way you authenticate differs.

**If your organization is on Claude Platform on AWS,** send requests to the Claude Platform on AWS base URL with that platform's authentication. An Admin API key isn't used. AWS IAM authorizes the calls through the `ListAccountUsage` and `ListAccountCost` actions. Plan around two limits:

- A request sees only the workspaces in the AWS region of the endpoint it calls. Covering the whole organization takes one call per regional endpoint.
- Seven dimensions are `null` on every row: `user_profile_id`, `claude_tag_category`, `claude_tag_user_id`, and the Claude Managed Agents dimensions `agent_id`, `environment_id`, `deployment_id`, and `session_id`.

**If you use Claude Models on Google Cloud (Anthropic managed),** call the organization-level base URL with Google Cloud credentials in place of an Admin API key. Permissions are per endpoint: grant the IAM permission `usageAnalytics.list` for `/usage` and `costAnalytics.list` for `/cost`.

**If you need one report for a parent organization and its child organizations** (the organizations linked under it), use a key with the `read:analytics` scope that was created at the parent organization level. Each row then sums the children by default. Only a parent's key can use the two parameters that change this:

| Goal | Parameter |
| --- | --- |
| Separate rows for each child | `group_by[]=organization_id` |
| Report on selected children only | `organization_ids[]` |

An ID in `organization_ids[]` that doesn't belong to one of the parent's children matches nothing.